**Rolling Claude Code out to 40 developers on Amazon Bedrock. Can I just tell everyone to use the `opus` alias so they always get the latest model?**

No, that alias doesn't track the latest release. When Claude Code runs on Amazon Bedrock with nothing pinned, aliases such as `sonnet` and `opus` resolve to Claude Code's built-in default for Bedrock. That default can lag behind the newest release, and it may be a model that isn't yet available in your AWS account.

For a deployment to multiple users, pin specific model versions by setting the `ANTHROPIC_DEFAULT_*_MODEL` environment variables to exact Bedrock model IDs. Each alias then points at the version you chose for all 40 developers:

```bash
export ANTHROPIC_DEFAULT_OPUS_MODEL='us.anthropic.claude-opus-4-8'
export ANTHROPIC_DEFAULT_SONNET_MODEL='us.anthropic.claude-sonnet-4-6'
```